The editors of a cookbook publisher want Claude to use metric units in every Slack channel, while the baking channel also wants oven temperatures double-checked. Their developer assumes that giving the baking channel its own instructions will replace the house rule, so she plans to paste the metric text into both places.

With the Claude Tag API (beta, Claude Enterprise organizations only), she doesn't have to. A Claude Tag setting changed on a workspace applies in every channel that doesn't set its own value, so for most settings a channel's value takes the place of the workspace's. Instructions are the exception: a channel adds its own instructions to those of the workspace.

She puts the metric rule in the workspace's instructions once, and only the temperature rule on the baking channel. Both apply there, and the other channels get the metric rule.